# Case study: one inventory agent, four change requests

A retailer's agent on Claude Managed Agents changed shape four times. Each request raised the question of how a session (a single run of the agent) should begin.

**Version 1: "Let staff ask it about stock."** Questions arrived one after another, so each session started with `user.message`, the kickoff for conversations and for streams of requests.

**Version 2: "Produce a reorder spreadsheet."** This was a single deliverable, which made `user.define_outcome` with a rubric the default. One engineer proposed sending a `user.message` as a second kickoff to add context. That was rejected, because a session takes one kind of kickoff or the other and never both.

**Version 3: "Update the restock tickets in Linear."** No artifact came out of these runs; they altered records in an outside system. The team went back to `user.message`. This version also declared a Linear MCP server, and the first session creation failed with a 400 naming blocked hosts. The environment used `limited` networking and gave no access to the server. Setting `allow_mcp_servers: true` resolved it; adding every MCP server domain to `allowed_hosts` was the other available fix.

**Version 4: "Do it every morning."** The first idea was an external timer that created a session and sent its kickoff. Claude Managed Agents has a built-in route: a deployment, made by calling `deployments.create()` with `schedule` and `initial_events`. Each firing creates the session autonomously, so the team deleted its per-session kickoff code.